**Origin data on the floor plan, none on the brochure**

A real estate listing tool has Claude produce a floor plan image, a short walkthrough clip and a PDF brochure. The developer wants buyers to see where each asset came from and notices that only two of the three hold origin information.

That split is expected. On the Claude API, supported image, video and audio files that Claude produces in the code execution tool's sandbox carry C2PA Content Credentials, a signed manifest in the file's metadata, when downloaded through the Files API. Supported formats include:

- PNG, JPEG, GIF, WebP, TIFF, HEIC, AVIF and SVG
- MP4 and MOV
- MP3, WAV, FLAC and M4A

A PNG floor plan and an MP4 clip are therefore signed. The brochure is not, since PDFs, text files and office documents are unsupported formats for signing. The listing tool should show origin details only for files in supported media formats.